**If I say yes at Gate 3, what exactly have I signed off on?**

Only what was put in front of you. In the rfq-to-quote skill of Claude for Manufacturing, Gate 3 is where the estimator confirms the internal estimating model, and a yes covers that model, those tolerances as read, those datums and that operation list. Three things fall outside it. A later drawing revision is not covered. No hour is approved, because hours are derived after the gate. A cost-down idea is not approved either. So if the customer issues a new revision of the drawing afterwards, your earlier yes does not extend to it.